Kwame's team uses Claude Platform on AWS, and a friend has sent him a bucket-registration command that points at `api.anthropic.com`. He needs to know what to change.

The command calls Create External Storage, a beta endpoint that registers a bucket in the organization's own cloud account. On Claude Platform on AWS, the request goes to the host `aws-external-anthropic.$AWS_REGION.api.aws` and is signed with AWS credentials. The path, the JSON body and the `anthropic-version` and `anthropic-beta` headers match the direct Claude API example:

```bash
curl https://aws-external-anthropic.$AWS_REGION.api.aws/v1/organizations/external_storage \
    -H 'Content-Type: application/json' \
    -H 'anthropic-version: 2026-10-21' \
    -H 'anthropic-beta: efs-2026-10-01' \
    --aws-sigv4 "aws:amz:$AWS_REGION:aws-external-anthropic" \
    --user "$AWS_ACCESS_KEY_ID:$AWS_SECRET_ACCESS_KEY" \
    -H "x-amz-security-token: $AWS_SESSION_TOKEN" \
    -H "anthropic-workspace-id: $ANTHROPIC_AWS_WORKSPACE_ID" \
    -d '{
          "provider_config": {
            "account_id": "111122223333",
            "bucket_name": "acme-safety-retention",
            "region": "us-east-1",
            "type": "aws"
          },
          "user_profile_id": "uprof_01SDCCSbTxrXDpWc1phhtcfK"
        }'
```

On this platform, `aws` storage gets its bucket ARN as its ID rather than an `estrg_` value.